With a newborn at home, Dele cannot keep up with the day-by-day calendar that came with his commercial bar course. He has stopped following it and needs something else to tell him what to study each day.

Replace mode covers this in the study-plan skill (`/law-student:study-plan`) of the Law Student plugin in Anthropic's claude-for-legal repository. When a student's profile names a commercial prep course, the skill offers a choice between supplement and replace. Replace is for a student who is not following the course calendar, for example because its pacing doesn't work for their life. Dele drops that calendar, and the skill builds the whole plan: subjects, hours, phases and schedule. He cannot keep both, because the skill holds that two full curricula burn a student out. The choice goes into the YAML plan:

```yaml
prep_course_mode: replace
```